The Models API on Claude Platform can be used to check whether a Claude model is able to run without thinking. The check is useful because thinking configuration is specific to each model. The page `https://platform.claude.com/docs/en/build-with-claude/thinking.md` documents the configuration per model, identifies which models can run without thinking, and shows how to perform the check through the Models API.